Before committing a full design run to her institute's scheduler, a bioinformatician wants proof that every tool works on a GPU node. Route B of Anthropic's Binder Gauntlet guide, which sends GPU steps to a cluster as batch jobs, handles this while preparing the working folder. It takes 15 to 30 minutes the first time, most of it spent finding out what the cluster calls its GPUs.

She follows the Route A folder setup and fills in the Kubernetes or Slurm block of `TOOLS.md`, using the shared filesystem on Slurm. She asks Claude to read that block, set up the work volume if on Kubernetes, submit one short test job that prints `nvidia-smi` and each tool's version, show the result and stop. She waits until the job has run on a GPU node and every tool has responded.